**Q: What goes on the right-hand side of `inference.model_id_overrides` in self-hosted Claude Managed Agents? Is it the same for every cloud?**

The keys of the map are always model IDs, and each value is the exact ID that the provider expects. What that ID is depends on `inference.provider`:

- With `foundry`, the value is a deployment name, so each model ID points at one of your Foundry deployments.
- With `bedrock` and `vertex`, the value is the exact model ID that the provider expects.

Those three are the only providers that the setting applies to. It has no default, and it is file only, so no environment variable sets it. Edit it in `compose.config.yaml` on Docker Compose or in the server Helm chart's `server.config` value on Kubernetes, then restart the servers.